**Q: I thought Claude Code needed an MCP server for every outside system. Do I have to set one up before it can open pull requests or look at our error dashboard?**

Not if the system has a command-line tool. When the information Claude needs lives somewhere else, such as an issue tracker or an error dashboard, that system's CLI is usually the easiest way in. With `gh` installed and signed in, for example, Claude will open pull requests and read review comments without any explanation from you.

An unfamiliar CLI takes little extra work, because pointing Claude at the tool's `--help` is enough. MCP, the open standard for connecting servers to Claude Code, is the route for systems that don't have a CLI.